**Q: My coding agent should think harder during debugging and ease off for boilerplate. Can effort vary within one cached conversation on the Claude API?**

Yes, through per-message effort. Editing the top-level `effort` setting invalidates the messages cache. Appending an empty system message that carries the new level avoids that invalidation and applies to later turns:

```json
{"role": "system", "content": [], "output_config": {"effort": ...}}
```

This requires the beta `mid-conversation-output-config-2026-07-01`. Supported models are Claude Fable 5.1 and 5.2, Claude Mythos 5.1 and 5.2, Claude Opus 5, 5.5 and 5.6, Claude Sonnet 5.5 and 5.6, and Claude Haiku 5.5 with thinking on. Availability also depends on the platform, so confirm yours. A change placed after a turn of only `tool_result` blocks waits for the next user turn with new input.